# Questions about when web tool settings take effect in Claude Managed Agents

These answers concern `web_search` and `web_fetch` in Claude Managed Agents, a beta that requires the `managed-agents-2026-04-01` header. The domain settings are `allowed_domains`, the only hosts a tool can reach, and `blocked_domains`, the hosts it cannot reach.

**The API accepted my agent. Are its web settings certain to work in a session?**

No. Validation happens on agent create and update, and on session create and update when the request supplies `tools`. One more check takes place inside the session, at the moment it first initializes the tool. A setting that has become invalid since it was accepted fails there.

**What does that failure look like?**

The session emits a `session.error` event and goes back to `idle`, with no automatic retry. This differs from a `web_fetch` call to a URL outside the domain list, which returns an error result to the agent in an `agent.tool_result` event with `is_error: true` and the code `url_not_allowed`.

**Are the lists fixed once a session has started?**

They can be changed. While the session is idle, update its tools with new `allowed_domains` or `blocked_domains` values. The remainder of the session runs under the new lists.

**Can a domain setting give the grader web access in an outcome-driven session?**

It cannot. The grader in outcome-driven sessions runs without `web_search` and `web_fetch`. Adding hosts to `allowed_domains`, or removing the restriction entirely, makes no difference to it.

**How do I remove a restriction when updating?**

Omit the field or send `null`. An empty list is rejected with a 400 `invalid_request_error`.